A school district on Claude Enterprise built a report screen with a checkbox labeled "hide departed teachers." It works on the per-person view, but ticking it on the per-model view produces a 400 error.

The checkbox sends `exclude_deleted_users`, which the Usage and Cost Analytics API (beta) accepts only together with `group_by[]=actor`. A request that lacks this grouping fails with a 400, so the developer should disable the checkbox on such views or add `actor` to the grouping. The filter is also narrower than the label may suggest. It drops a row only when its `actor` is a user with `deleted: true`. Rows for other identities remain, and so do rows with `actor: null`, which represent unattributed usage. To show users only, the screen also needs `actor_types[]=user_actor`.